**Subagent or skill: Anthropic's advice for Claude Code**

"Steering Claude Code," Anthropic's article of June 18, 2026, gave a rule for choosing between subagents and skills. A subagent, which runs in its own isolated context window, suits a side task such as deep search, a log analysis pass or a dependency audit, when its intermediate results would clutter the main conversation and won't be referenced again. A skill suits a procedure that should play out inside the main thread, where the user can see and steer each step.